Linking a Claude API memory store's YAML file to its JSON schema takes one line, placed above the fields:

```yaml
# yaml-language-server: $schema=https://platform.claude.com/schemas/ant/beta/memory_store.json
name: Review notes
```

For an environment, swap the URL for `https://platform.claude.com/schemas/ant/beta/environment.json`. In files written for `ant apply` (`ant` CLI 1.30.0 or later), this first-line pointer is the `yaml-language-server` comment with its `$schema` value.